**Which model has 1M context at $8/$40 per Mtok?**

A 1M context window, a price of $8/$40 per million tokens (Mtok) and cache reads at $0.20/Mtok are the figures that the Claude Code changelog lists for the model that became the default Fable model in release 2.1.321. Cache read prices vary by model, so the $0.20 figure should not be carried over to others. The model is Claude Fable 5.2, identified as `claude-fable-5-2`.